Priya, a technical writer, asks Claude Code to fix a typo in a skill that reached her terminal from her claude.ai account. She wonders whether editing the local file also updates the account. She also can't see why a plugin she installed with `/plugin` is absent when Claude lists plugins.

Claude Code 2.1.275, dated September 17, 2026, addressed both points. Skills enabled on a claude.ai account land in a synced account-skills folder, and the results of the Write and Edit tools for files in that folder were improved: they state that the change is not saved to the account and explain how to save it.

The release also improved the description of the `ListPlugins` tool so that Claude knows its scope. `ListPlugins` covers plugins enabled on the claude.ai account, and it leaves out plugins installed locally with `/plugin`, such as Priya's.